The `basis` field on each datum in the claude-for-manufacturing geometry estimate contract (an Anthropic plugin) is `stated` or `inferred`, and the contract's worked example, which uses sample data, shows both. Datum A is identified on the drawing, so it is `stated`. Datums B and C are referenced in the KC-2 feature control frame without their features being identified, so they are assigned from the dimension scheme, marked `inferred`, and raised in `questions_for_estimator` for confirmation at Gate 3, the estimator's review.

```yaml
datums:
  - { label: A, feature: "bottom face", basis: stated, source_ref: "drawing p1, view A, zone C3" }
  - { label: B, feature: "long side face", basis: inferred, source_ref: "drawing p1, KC-2 frame; feature not identified" }
```